The quote a customer may receive and the cost sheet that stays inside the plant are kept in separate marked blocks. One opens with `=== CUSTOMER QUOTE — SENDABLE ===`, the other with `=== INTERNAL COST SHEET — NOT FOR CUSTOMER ===`, and both close with `=== END ===`. The outbound check applies to the sendable one, and the estimator reviews and releases it at Gate 4. In Anthropic's Claude for Manufacturing plugin, `quote-build` emits these documents at step 11 of the `rfq-to-quote` skill.